**Claude for Excel: availability and installation**

Claude for Excel, the sidebar that lets Claude read and work on an entire Excel workbook, is available on all paid plans. To install it, a user goes to Microsoft AppSource and uses the listing named Claude for Microsoft 365. After installation, a good first prompt on any inherited spreadsheet is "Walk me through this workbook."